`temperature`, `top_p`, and `top_k` are the sampling parameters of the Messages API, and all three have to come out of requests sent to Claude Haiku 5.5. The removal applies whichever earlier Haiku model the code started on, whether Claude Haiku 4.5, Claude Haiku 3.5, or Claude Haiku 3. The migration step deletes the fields; it does not adjust their values.